**Q: Easiest setup for my Claude connector seems to be putting the key in the URL, like `?apiKey=`. Any harm in that?**

A: Yes, so don't do it. A remote MCP server used in Claude should never accept a credential in the URL, whether through `?apiKey=`, `?token=`, or a similar query parameter. URLs get recorded in server logs, proxies, and browser history, which would expose the key in each of those places. The MCP authorization specification also prohibits access tokens in the query string. Have your server read the API key or bearer token from a request header instead; standard names such as `authorization`, `x-api-key`, and `x-auth-token` work for every connector.